One API key can carry very different kinds of Claude API work: requests a person is waiting on, and a job that runs overnight. Dividing their combined spend by their combined task count gives a number that describes neither. For that reason a cost audit keeps a separate profile, a separate lever ranking and a separate validation for each kind of work. The `/claude-api cost-optimize` workflow refers to these distinct workloads as traffic classes and identifies them during Step 0.